At the end of term, a clinical professor is writing student evaluations. He wants to look back at which drafts he approved, which he edited, and which he sent back.

His clinic runs the "formal review queue" supervision style in Anthropic's Claude for Law School Clinics plugin (legal-clinic). Under that style, the supervisor-review-queue skill holds student work for his approval and logs every action he takes, whether approve, edit-then-approve or return. The skill treats approval logs as clinic records. They document that a licensed attorney, solicitor, barrister, or other authorised legal professional in the clinic's jurisdiction reviewed student work before it went to a client or court. According to the skill, that record matters for two things: the clinic's own compliance and student evaluation. For items he edited, the log also preserves the student's original.